**We never tag anything in our books. Am I right that the cash-flow-snapshot skill can still spot my regular monthly bills by their pattern?**

That's correct. The skill, from Anthropic's Small Business plugin, tells Claude to look for accounts payable (AP) entries that appear in 3 or more consecutive months with the same vendor and a similar amount, within ±10%. Entries that meet those conditions are treated as recurring fixed costs in the forecast. Claude is also told to surface the list to you and ask about it, with wording the skill supplies: "I'm treating these as fixed monthly costs — does that look right?"